A financial-modelling assistant built on the Claude API now runs on a cheaper configuration chosen through evals. The final check showed lower cost, but scores bounced around more than before. The developer is tempted to quote the earlier, cleaner run that picked the winner.

The headline of an eval-driven cost search has to be the number from the confirm, the pre-registered set of fresh runs of the winner, rather than the selection round's. This holds when the confirm disappoints. In a measured frontier-hard migration, the winner drew 11 of 20 at selection, then 11, 6 and 11 on three confirm runs, failing the confirm's stability clause. The honest verdict was "cost cut firm, mean quality comparable within noise, noisier than baseline".

The developer's report should likewise give confirm numbers and cover cost, mean quality and stability separately.